`bedrock_mantle`, `bedrock` and `aws` are modules under `anthropic::platforms` in the Anthropic Rust SDK (in beta). The `bedrock_mantle` module serves Amazon Bedrock's `bedrock-mantle` endpoint, and the `bedrock` module serves `bedrock-runtime`. One Cargo feature, `bedrock`, turns on both of them. The `aws` module is for Claude Platform on AWS and has its own Cargo feature, also named `aws`.

```bash
cargo add anthropic --features bedrock   # Amazon Bedrock, either endpoint
cargo add anthropic --features aws       # Claude Platform on AWS
```